A print shop chain's developer sketches two admin buttons for the proofing-checklist plugin: "freeze on this version" and "unfreeze". Only the first can be built. In Claude Enterprise, freezing an organization-owned plugin is called pinning, and the Plugins API reports it as `served_version_pinned: true`. A pinned plugin can never be unpinned.

Three actions pin a plugin. Her tool can choose a version with `POST /v1/organizations/plugins/{plugin_id}` using an Enterprise Admin API key with the `write:plugins` scope. An administrator can choose a version in claude.ai. A member or an administrator can publish a version into the plugin, which pins it once the publish goes through. Any of the three can later pin the plugin again, to the same version or to another one. The second button should therefore become "move to another version", and the first should warn that it is irreversible.